**Two steps for each imported project**

Using an imported project's files in Chat depends on adding its folder once more on the new device. The project's instructions need a separate action: the user opens the project's page and accepts them, one project at a time. Projects therefore count among the items that move but need a step from the user when data travels by export and import in Claude Desktop on third-party (3P).